**Four metrics move, two are claimed**

Nonconformance closure time and escape response time are both moved by the `ncr-writeup` skill during a chain run, yet the chain leaves them unclaimed, since its name refers to the corrective-action loop. The measures that it does take as its own are first-pass yield and the closure time of CAPAs (corrective and preventive actions), and `root-cause-capa` owns that pair. The chain in question is `inspection-to-capa`, from Anthropic's Claude for Manufacturing plugin.